**Last-approved settings in Claude Code**

The last-approved settings are what Claude Code keeps when a user can't answer the security approval dialog for server-managed settings, the policy delivered by a Teams or Enterprise organization. Two cases lead here: an interactive session that is unable to show the dialog, and an error that closes the dialog before the user responds. In both, the newly delivered settings that need approval are not applied, and the dialog appears in the next session able to show it.